**Q: What's Junie, and when did it come out?**

Junie is JetBrains' AI coding agent, launched in January 2025. According to Anthropic's customer case study on JetBrains, it is designed to handle tasks of any complexity for developers. With the launch, JetBrains proposed a new way of working with AI tools in its integrated development environments (IDEs), in which an agent acts as a collaborator in a project. Coupled with JetBrains IDEs, Junie can do more than propose solutions for a task: it can also run and test the code and explore the entire project.